**Calling Claude from a C# application**

A team that writes its software in C# and wants that software to send requests to the Claude API has an official library for the job. That library is the Anthropic SDK for C#. It runs on .NET Standard 2.0 or later and is published on NuGet under the name `Anthropic`, where versions 10 and up are the official SDK.